**I've used `client.beta.messages.toolRunner` plenty. Is there an equivalent for managed-agents sessions, and does it keep my claimed work item alive?**

There is an equivalent, but it doesn't keep the item alive. In the Anthropic TypeScript SDK, `client.beta.sessions.events.toolRunner(...)` is a `SessionToolRunner`, the sessions-side counterpart to `client.beta.messages.toolRunner`. For each call that the session is waiting on, it runs the matching tool, posts the result, and yields a `DispatchedToolCall`. Using it directly lets you observe every call in a self-hosted environment.

The session tool runner sends no heartbeats for the work item. Heartbeats come from the self-hosted worker, `client.beta.environments.work.worker({ ... })`, which keeps the item alive until the session is done.